**Q: Someone told me a single HubSpot employee built a whole internal AI training hub in about three hours with Claude Cowork. Did that happen?**

Yes, by the account of the person who built it. Tim B., Principal AI Technical Specialist at HubSpot, used Claude Cowork to build an internal AI enablement hub for the company's blog team and summed it up as "One person, one session, three hours with rave feedback the same week." Tim B. also said the quality was much better than it would have been without Cowork. In Anthropic's Q&A with HubSpot leaders, Tim B. went beyond that one build and said that a multi-week project involving multiple teams is now typically reduced to a few hours.